A controller reviewing variance commentary can either fix a sentence by hand or ask Claude to make the change. The second route is a comment left in Claude Docs with the **Send to Claude** option checked. Both routes depend on the controller having edit access, which the doc's author gives by clicking **Share**. The author should do this once the commentary's numbers agree with the export they came from.